**Bug report: tabletop campaign bot loses its compaction block**

**Environment.** Anthropic Python SDK, Claude Opus 5.6, beta compaction on the Claude API. Compaction summarizes earlier context server-side when input tokens reach a trigger.

**Code at the time of the report.**

```python
response = client.beta.messages.create(
    betas=["compact-2026-01-12"],
    model="claude-opus-5-6",
    max_tokens=16000,
    messages=messages,
    context_management={"edits": [{"type": "compact_20260112"}]},
)
text = next(block.text for block in response.content if block.type == "text")
messages.append({"role": "assistant", "content": text})
```

**Observed.** In a very long campaign, one response contained a `compaction` block. The stored history has no trace of it.

**Ruled out.**

- *The request.* It uses `client.beta.messages.create`, the right beta string and the right edit type, and it sends the accumulated `messages` on each turn.
- *A missing trigger value.* None is required. Compaction fires automatically at the default of 150K input tokens.
- *An interrupted reply.* The response's `stop_reason` was `end_turn`, which means that Claude finished naturally. Like `stop_sequence`, the value for hitting a custom stop sequence, it marks a stopping point with no follow-up action listed.

**Cause.** The final line saves only the extracted string. The `compaction` block is a separate item in `response.content`, so filtering for text leaves it behind, and the next request goes out without a block that the API needs to receive again.

**Fix.** Store the complete content as the assistant turn and use the text only for display:

```python
messages.append({"role": "assistant", "content": response.content})
print(next(block.text for block in response.content if block.type == "text"))
```

**Verification.** After a turn that compacts, confirm that the last assistant entry in `messages` still holds the `compaction` block.